**Inference provider choice belongs to self-hosting**

Inference provider choice means deciding where model calls are sent, and only self-hosted Claude Managed Agents offers it. The server can direct them to the Claude API, to a cloud provider, or to a model gateway of your own. Some features, including web tools and fast mode, depend on which provider you select, so check them against your choice.